**A context-limit branch that never runs on an older model**

A developer writes a branch for responses that fill the context window, points the Claude Messages API request at a model earlier than Claude 4.5, and sees that the branch is never taken. On those earlier models, `model_context_window_exceeded` is an opt-in stop reason, whereas Claude 4.5 and later models can produce it with no opt-in. The missing piece in the older model's request is the beta header `model-context-window-exceeded-2025-08-26`.